**Which remote setups let me edit files directly in the file pane of Claude Desktop's Code tab?**

Two do: SSH sessions on a Linux machine and WSL sessions. In those, you can edit most text files in the file pane, provided you're running Claude Desktop v19.28495.1 or later. The pane is view-only in several other situations, including cloud sessions, SSH sessions where the remote machine runs macOS or Windows, and any SSH or WSL session that uses a third-party provider. That last case means a Linux SSH session is still view-only if a third-party provider is involved. Whenever the file pane won't accept your edits, ask Claude to edit the file.